With Live sharing, other people viewing a Claude artifact cause approved connector calls to run using the access of the member who shared the connector (an MCP server), within what the organization's sharing settings allow. The artifact can save the results. The moment a member switches this on for one of their connectors is logged in the Compliance API activity feed under the type `claude_artifact_connector_share_created`:

```
GET /v1/compliance/activities?activity_types[]=claude_artifact_connector_share_created
```